**`view` with and without `view_range`**

`view`, the reading command of Claude's text editor tool (`str_replace_based_edit_tool` in the Messages API), can cover an entire file or only some of its lines. The optional `view_range` parameter selects the lines: an array of two integers, the start line followed by the end line.

```json
{"command": "view", "path": "primes.py", "view_range": [16, 22]}
```

The parameter applies to files only. A directory view such as the following has no use for it:

```json
{"command": "view", "path": "src/"}
```